**From a schema file on disk to a structured outputs request in PHP**

Teams often keep JSON schemas in files instead of in code. The Claude PHP SDK accepts such a schema for structured outputs once it is an associative array. Before sending it, set `additionalProperties` to `false` on each object, strip unsupported features (they cause a 400 error), and drop keywords outside JSON Schema, such as OpenAPI's `nullable`.

```php
$schema = json_decode(file_get_contents('ticket.json'), associative: true);

$message = $client->messages->create(
    maxTokens: 1024,
    messages: [['role' => 'user', 'content' => 'The login page is down.']],
    model: 'claude-opus-5-6',
    outputConfig: OutputConfig::with(format: JSONOutputFormat::with(schema: $schema)),
);
```

The array goes into `JSONOutputFormat::with(schema: ...)`, that result becomes the `format:` of `OutputConfig::with()`, and the whole value is passed as `outputConfig:`.